# Runbook: a Python job that outlives its Claude Platform on AWS token

**Situation.** A dispatcher process holds AWS credentials and starts a Python job that calls Claude Platform on AWS for about 20 hours. The job authenticates with a short-term API key, which is a time-limited token sent as `Authorization: Bearer <token>`.

**Before the first run.** Check the IAM principal whose credentials generate the token. It needs the same permissions as a principal that signs requests with SigV4, including `sts:GetWebIdentityToken` and `sts:TagGetWebIdentityToken`, and it also needs `aws-external-anthropic:CallWithBearerToken`. AWS publishes token generators for JavaScript, Python and Java, and each finds AWS credentials through the standard provider chain.

**Issuing a token.** The first half of this code belongs in the dispatcher and the second half in the job:

```python
from token_generator_for_aws_external_anthropic import TokenGenerator
token = TokenGenerator(region="us-west-2").get_token()

from anthropic import AnthropicAWS
client = AnthropicAWS(api_key=token, aws_region="us-west-2")
```

`AnthropicAWS` is the beta Python client for the platform, and `api_key` is the same option that takes a key generated in the AWS Console.

**Planning renewals.** One token cannot cover 20 hours. The lifetime defaults to 12 hours and never exceeds 12 hours. It is shorter when the dispatcher requests a shorter duration or when the dispatcher's AWS credentials expire first. Because the SDK does not refresh short-term keys automatically, an expired token calls for two actions: the dispatcher generates a new token, and the job constructs a new client with it.

**Keeping the region.** Every rebuilt client still needs `aws_region` or a region in its environment. The client uses the region to sign SigV4 requests and to build the base URL, and it has no default, so it fails with an error when it needs a region and finds none. The exception is an API key paired with a base URL in `ANTHROPIC_AWS_BASE_URL`.